`aws-actions/configure-aws-credentials@v4` is the action that configures credentials in the Claude Code Action example workflow for AWS Bedrock with OIDC (OpenID Connect). It receives `role-to-assume` from the secret `AWS_ROLE_TO_ASSUME` and `aws-region` set to `us-west-2`. This step comes before `anthropics/claude-code-action@v1`, which later runs with `use_bedrock: "true"`.

```yaml
- name: Configure AWS Credentials (OIDC)
  uses: aws-actions/configure-aws-credentials@v4
  with:
    role-to-assume: ${{ secrets.AWS_ROLE_TO_ASSUME }}
    aws-region: us-west-2
```